**Decision guide: does InfiniteWatch MCP fit the job?**

InfiniteWatch MCP is a connector for working with InfiniteWatch customer interaction data inside Claude. Three questions settle whether a given job suits it.

**1. Does the job only read and analyze data that already exists?**
If so, the connector fits, because retrieving and analyzing existing InfiniteWatch data is what it does. If the job requires changing anything, it does not fit. The connector is read-only, so it cannot create, modify or delete customer interaction data. Sending that data and performing bulk exports of it are also beyond its abilities.

**2. Is the data available to this user in the selected organization?**
The connector uses InfiniteWatch authentication and organization selection. Every connection and every tool call is scoped to the organization that the user has selected. Data from outside that organization is out of reach, and so is data inside it that is not available to the user.

**3. Is the job covered by the connector's tools?**
InfiniteWatch MCP provides eight tools in total: `get_insights`, `get_examples`, `diagnose_issue`, `analyze_trend`, `compare_channels`, `summarize_interaction`, `ask_how_to` and `ask_infinitewatch`.

Two cases show how the checks play out. A request to summarize an existing customer interaction that the user can access in the selected organization passes all three. A request to export the organization's customer interaction data in bulk fails the first check, even for a user who is authenticated and has selected the right organization.